**Q: I disabled `subagents.inline_agents` on my `multiagent_20261001` agent in Claude Managed Agents. Workflows are still enabled. Have I fully stopped it from defining its own agents?**

Not yet. In Managed Agents (beta), `subagents` and `workflows` each have an `inline_agents` setting, which governs agents that the coordinator defines itself. You've closed the one under `subagents`. With dynamic workflows on, the one under `workflows` needs the same treatment. The full set of changes is:

1. Set `subagents.inline_agents` to `{"type": "disabled"}`, as you did.
2. Set `workflows.inline_agents` to `{"type": "disabled"}`.
3. List the workers in `workflows.predefined_agents`.

Steps 2 and 3 apply whenever workflows are on, and `multiagent_20261001` enables them by default, so they apply even if you never wrote a `workflows` setting.